**Settings seem to be ignored after a Compose upgrade**

Default behavior where you expected your own configuration, with nothing warning you about it, can mean that the settings file never reached the new release of self-hosted Claude Managed Agents. On Docker Compose, think back to the preparation step: did the `keep-names.sh` script fail or get skipped the first time? If it did, the settings have to be carried over separately. Go to the old Compose directory, run `cp compose.config.yaml "<new-directory>/"` with the new Compose directory's full path, and then reapply whatever you had changed for the new release. The file being copied, `compose.config.yaml`, is the settings file.